**Confirming that a callback answers your own request**

Before acting on a redirect from `auth.claude.com`, an app needs to confirm that the redirect answers the request that the app made. Sign in with Claude, which is in beta, requires this on every callback, including those that report an error. If the random value stored at the start or the issuer is absent or wrong, the app stops and sends the browser to an error page so that the authorization code doesn't stay visible in the URL. The order of the checks is fixed: first `state`, next `iss`, and last `error`.